"I already picked Organization in the dropdown, and there's still nothing about keys," writes a developer of a solar-panel quoting tool. She is on the Data retention page of the Claude Console, trying to bring the company's own key to Claude Platform.

Selecting **Organization** at the top of that page is the right first move for finding the **Encryption keys** section, which belongs to customer-managed encryption keys (CMEK). If the section is missing even then, two explanations remain:

- Her role doesn't include the section.
- CMEK isn't turned on for her organization.

For the second case, she should contact the company's Anthropic account team, because the account team turns CMEK on.